An immunologist joins a review of designed miniproteins and sees that a computational scan predicted several peptides in one design that could be presented to immune cells. She asks whether that count is high or ordinary, and how to compare proteins of different lengths.

The Binder Gauntlet skill in anthropics/life-sciences sets the reporting format with both questions in view. After an HLA class II binding predictor scans 15-mers against a reference DRB1 panel, Claude is told to report predicted strong-binder density per 100 residues, which puts long and short proteins on one scale. That figure is placed beside the same number for reference proteins run identically. This follows the general rule of the skill's developability checks, which is to report values, compare them to reference proteins or controls, and not invent pass/fail cut-offs. The immunologist judges the design against those references.